Moving the Claude Cookbook content moderation pipeline from ads to marketplace listings or community comments is a matter of swapping data. Everything about advertising lives in three files, and the compiler, extractor and rule engine stay the same. The policy prose goes in `policies.md`, the fields to extract go in `schema.json`, and the context schema goes in `context.json`. Together, those three files are what the notebook calls a domain.